**Executor: its place in the browser use loop**

The executor is the part of your application that drives the browser and produces tool results for the Claude API's browser use tool (`browser_toolset_20260801`). It sits in the middle of an agent loop. Claude returns calls to member tools, the individual browser operations such as `navigate` or `read_page`. The executor performs them, and your application sends the results back in the next request. That cycle repeats until Claude replies in text. Nothing in the loop runs on Anthropic's side, and the tool isn't currently available in Claude Managed Agents.